**Worked example: getting grading approved for a Claude report generator**

A team's app uses the Claude API to read a PDF and write an HTML summary. They build an eval with `/claude-api build-eval`. Having no baseline to compare against, they choose a pointwise rubric, in which a judge model scores each output against written criteria. That choice settles the data shape: each case's `expected` field holds its rubric text. A programmatic check would have needed a literal target there, and pairwise comparison a baseline response.

The proposal lists the included criteria and also the rejected ones, with a reason for each. "Uses section headings" was dropped as cosmetic. Seeing it listed, the owner could restore it but decides not to. The owner's request "don't cite Wikipedia" appears in generalized form as "cites credible sources". A separate line about reliable references was removed because it scored the same thing again.

Latency, cost and output tokens are logged for every case and shown as their own columns beside the quality score, never blended into it.

Five pilot cases are graded. Each involves an input PDF and generated HTML, so the team fills the `attachments` slots, and the files render in the Transcripts tab of the full `report.html` viewer. Had they used the lite report, the owner would have been given the file paths to open.

The owner agrees with four grades and disputes one, where the judge marked down an informal tone that the owner doesn't mind. One disagreement is enough to call the rubric unready. The team revises it, grades a fresh batch, and asks again whether any score seems wrong or anything important is missed. This time the judgments line up, and the owner gives an explicit yes.